`thinking.type`, the Claude Messages API field that can turn off thinking on models that allow it, should be changed between turns. It should not be changed during a tool loop, the back-and-forth in which Claude calls tools and receives their results. A change has two cost effects to plan for. Cached messages miss after the switch, and thinking blocks kept from earlier turns continue to be billed as input.